In a data analysis assistant, Claude often asks for two things in one turn: a quick table schema and a warehouse export that runs for minutes. The schema is ready at once, yet Claude says nothing until the export is done, and the analyst's follow-up question sits unanswered.

That is how ordinary tool results work on the Claude Messages API: Claude gets none of a turn's tool results until the slowest call returns. Async tools remove the blockage. The application answers the export call right away with a `tool_result` block that has `status: "running"`, declares the wait tool in `tools`, and sends the export's outcome later.

While the export runs, Claude can call the application's other tools, tell the analyst what's happening, and answer the analyst's next message.